**Ending a member's sign-ins without removing them**

Sometimes an admin needs every sign-in of one person to a Claude organization to end while the person keeps their membership. One case is a Claude Code sign-in that Claude Desktop already made on a remote machine for an SSH session, which can otherwise last up to 30 days. Go to **Organization settings > Members** at claude.ai, find the person's row and open its menu. The item that ends all their sign-ins, remote machines included, is **Sign out everywhere**.